**Comparison: model access across Claude plans**

Claude's pricing page from Anthropic lists four models by name: Fable, Opus, Sonnet and Haiku. Access to them differs by plan.

| Plan | Fable | Opus | Sonnet and Haiku | Usage credits | Priority access at high traffic times |
|---|---|---|---|---|---|
| Free | No | No | Yes | No | No |
| Pro | Usage credits | Yes | Yes | Yes | No |
| Max | 50% of weekly limits | Yes | Yes | Yes | Yes |
| Ultra | 50% of weekly limits | Yes | Yes | Yes | Yes |
| Team | 50% of weekly limits on premium seats | Yes | Yes | Yes | Yes |
| Enterprise (self-serve and sales-assisted) | Yes | Yes | Yes | n/a | Yes |

Sonnet and Haiku reach every plan, and Opus is missing only from Free. Fable has the most conditions. A Pro subscriber reaches it through usage credits, Max and Ultra subscribers can spend half of their weekly limits on it, and on Team that share applies to premium seats. Both Enterprise plans include Fable, and usage credits are listed as not applicable for them.

The context window entry does not change with the plan: every plan shows up to 1M, varying by model.

Speed is priced separately. Anthropic states that fast mode for Opus 5.5 and Fable 5.2 gives up to 2.5x faster speeds at 2x standard pricing.